**Walkthrough: a haiku generator in Go using a key that spans workspaces**

Suppose that your Claude API key is not scoped to one workspace and you want a short poem printed in the terminal. This complete program uses Anthropic's Go SDK:

```go
package main

import (
    "context"
    "fmt"
    "log"

    "github.com/anthropics/anthropic-sdk-go/v2"
    "github.com/anthropics/anthropic-sdk-go/v2/option"
)

func main() {
    client := anthropic.NewClient(option.WithHeader("anthropic-workspace-id", "wrkspc_..."))

    response, err := client.Messages.New(context.Background(), anthropic.MessageNewParams{
        Model:     "claude-opus-5-6",
        MaxTokens: 16000,
        Messages: []anthropic.MessageParam{
            anthropic.NewUserMessage(anthropic.NewTextBlock("Write a haiku about tide pools.")),
        },
    })
    if err != nil {
        log.Fatal(err)
    }

    for _, block := range response.Content {
        switch variant := block.AsAny().(type) {
        case anthropic.TextBlock:
            fmt.Println(variant.Text)
        }
    }
}
```

*The header.* Because this key is not tied to a single workspace, the client names one through `anthropic-workspace-id`. Replace `wrkspc_...` with your workspace id.

*The parameters.* Three fields are filled in: `Model`, `MaxTokens` and `Messages`. The prompt becomes a text block through `anthropic.NewTextBlock`, and `anthropic.NewUserMessage` turns that block into a user message.

*The call.* `client.Messages.New` yields `response` and `err`. Nothing reads `response` until `err` has been checked, and a failure ends the program through `log.Fatal`.

*The output.* The poem is not returned as one string. The loop visits each block of `response.Content`, asks for its concrete type with `AsAny()`, and prints `Text` for blocks of type `anthropic.TextBlock`.

*Variations.* Claude Opus 5.6 is the recommended default. Writing `"claude-sonnet-5-6"` or `"claude-haiku-5-5"` selects a cheaper tier of the current generation, and `"claude-fable-5-2"` selects Fable, the most powerful model.